**Q: I'm writing a small HTTP wrapper for uploading skill versions to the Claude API. Which Anthropic-specific headers should it support, and are any of them mandatory?**

The beta Create Skill Version endpoint (`POST /v1/skills/{skill_id}/versions`) defines three headers, and all three are marked optional:

- `anthropic-version` is a string, for example `2026-10-21`.
- `anthropic-beta` is an array of `AnthropicBeta` values.
- `anthropic-workspace-id` is a string.

Note the type difference for your wrapper: `anthropic-beta` is the only array. Apart from these three, a typical request to `api.anthropic.com` also carries `Content-Type: multipart/form-data` for the file upload and `Authorization: Bearer $ANTHROPIC_API_KEY` for authentication. The example request for Claude Platform on AWS does send `anthropic-workspace-id`, with the value `$ANTHROPIC_AWS_WORKSPACE_ID`.